Contentful MCP, the Claude marketplace plugin for managing Contentful content from Claude, lists tools for two related kinds of object, concepts and concept schemes. Concepts have `create_concept` and `delete_concept`. Concept schemes have `create_concept_scheme` and `delete_concept_scheme`. The Contentful Remote MCP App lets space admins control which Contentful tools are available to AI clients.